**I'm new to this. claude.ai gave me three zip files, I picked the first one, and the import wizard said "That doesn't look like a claude.ai export". Do I import them one at a time?**

No, select them all at once. When a claude.ai export arrives as several `.zip` files, the import wizard in Claude Desktop on third-party (3P) needs you to choose all of them together, so pick your three files in a single selection. The files should also be in the state in which you downloaded them. For an export that came as one file, the fix for this message is to choose that `.zip` file as downloaded. On versions before 4.23118.0, the message can also appear with a valid export after you click **Import** on the **Review** step.